**Getting a JWT in a shell to verify AWS federation**

After configuring the STS path of Claude API Workload Identity Federation, a developer can confirm it from a shell inside the workload. The check has two parts: obtain an STS-issued JWT, then exchange it directly at `https://api.anthropic.com/v1/oauth/token` and read what comes back. The first part uses the AWS CLI command `aws sts get-web-identity-token`:

```bash
aws sts get-web-identity-token \
  --region us-east-1 \
  --audience "https://api.anthropic.com" \
  --signing-algorithm RS256 \
  --duration-seconds 300 \
  --query WebIdentityToken --output text
```